A housing clinic's supervising professor set up Claude for her students in August. In October she notices that one of the courts on record is wrong. She doesn't want to answer every setup question again, and she doesn't want to open a configuration file and fix it by hand.

The legal-clinic plugin in Anthropic's GitHub repository anthropics/claude-for-legal has a skill for this, called customize. She types:

```
/legal-clinic:customize
```

The skill lets a user change one thing in the clinic profile, which is the plugin's saved record of how the clinic works. It spares her from re-running the whole cold-start interview (the initial setup) and from hand-editing YAML. The person who runs it is usually the professor, though sometimes it is a student.